**Q: Do I have to remember to renew Claude Max each time, and am I locked in once I subscribe?**

No to both. A Claude Max subscription is set by default to renew automatically at the end of each billing period, so your access to Max features continues without interruption and you don't need to take any action to keep it. You also aren't locked in, since you can cancel your paid plan at any time if you decide not to continue. Because automatic renewal is the default, canceling is the step to take when you don't want the Max plan to renew for another billing period.